An engineering manager at a freight company opens the results for a rebuilt invoicing module and finds that it did not fully pass. Four reasons are listed, and he wants to know what his team should actually run tomorrow morning.

In the Code Modernization plugin for Claude Code, the `modernize-verify` command gives each module one of three verdicts on whether it behaves like the legacy code: PROVEN, PARTLY PROVEN or NOT PROVEN. For PARTLY PROVEN or NOT PROVEN, the command tells Claude to take the reasons for the verdict in order and turn each one into a command for the next step. The action depends on the reason. A failure caused by the machine means running the suite elsewhere and verifying again, while an ordinary failing test in a rewrite points to `/code-modernization:modernize-transform $system <module>`. The manager's four reasons are therefore handled one after another.